`CLAUDE_PROJECT_DIR` is an environment variable that you can use in Claude Code hook commands. A hook is a command that Claude Code runs at a specific lifecycle point, and that command may call a script stored in your project. Referencing the script through `CLAUDE_PROJECT_DIR` makes the command work regardless of Claude's current working directory.